**Letting the user answer an MCP server's question personally**

Sometimes the person at the keyboard should be the one to respond to an MCP server's request for input, even though a hook is registered for that server in Claude Code. Getting the dialog to appear takes two things from the hook: it prints nothing, and its exit code is 0. The user's reply in the dialog is then what goes to the server. This pass-through outcome is one of the four that a Claude Code Elicitation hook can choose, next to accept, decline, and cancel.